**Q: From what I remember, the CourtListener plugin for Claude keeps search alerts and docket alerts as separate tools. True?**

True. The CourtListener plugin has four alert tools, arranged in two pairs. For search alerts, the tools are `create_search_alert` and `delete_search_alert`. For docket alerts, which concern the record of filings in a case, the tools are `subscribe_to_docket_alert` and `unsubscribe_from_docket_alert`. The verbs differ between the pairs: search alerts are created and deleted, while docket alerts are subscribed to and unsubscribed from. The Claude marketplace listing for this Free Law Project plugin describes the feature as setting up alerts for new opinions or docket updates.